The `Location` header returned by a download URL for the offline installer of Claude Desktop on third-party (3P) contains the version number. Each URL, such as `https://claude.ai/api/desktop/win32/x64/offline/latest/redirect`, redirects to the installer for the newest version whose rollout has completed. Tooling can detect a new version by sending a `GET` request without following the redirect. In a script, use `api.anthropic.com` in place of `claude.ai`, which can answer with HTTP 403.